**`/artifacts` in Claude Code**

`/artifacts` is a built-in Claude Code command that lists artifacts from two groups: the ones you own and the ones that are shared with you. From that list you can take one of three actions on an artifact, namely attach it to the session, open it in your browser, or copy its link. The command is available where artifacts are available.